**Our network team is asking: for Cowork and Claude Code activity, which side opens the connection, and who operates the servers?**

That depends on which route you pick. With the Compliance API session endpoints (Claude Enterprise organizations only), your side initiates: you query and export over HTTPS, a pull model, against infrastructure that Anthropic hosts. This holds for both local sessions (run on users' machines) and remote sessions (run in the cloud), and your existing Compliance Access Key is all the setup needed.

OpenTelemetry logging, available for Cowork and Claude Code, reverses the direction. Data is pushed as a stream to your OTLP collector, and you run both that collector and the storage. Before it works, an admin configures an OTLP endpoint and the content-capture settings.